**Q: Does running the VideoDB plugin eat into account credits? I think it does, but I want to check before I process a long recording.**

Yes, you have it right. The Claude marketplace listing for VideoDB, a plugin for video editing, transcripts, summaries, clips, subtitles and video search, says that processing and GPU sandbox compute use account credits. That names two things that draw on credits: processing, and compute in a GPU sandbox. For your long recording, expect the processing that VideoDB performs on it to use credits from the account, and the same goes for any GPU sandbox compute involved.